Progress update text in async tools on the Claude Messages API follows two rules. A progress update is a later `tool_result` block with `status: "running"` for a call that hasn't finished. Its `content` should state that the work is still running, and it should hold only output that Claude hasn't been sent yet. The job ID is the one thing that can be repeated.

```json
{
  "type": "tool_result",
  "tool_use_id": "toolu_03",
  "content": "Job 5 is still running. New output: step 3 passed.",
  "status": "running"
}
```